**Q: So I hooked up live transcription in a Windows Zoom Meeting SDK app and I'm logging every message, but my transcript is full of half-finished fragments. What am I doing wrong?**

You are recording streaming updates along with the final text. The Zoom plugin's Windows Meeting SDK captions guide says to process only messages of type `SDK_LiveTranscription_OperationType_Complete` as final transcription text. That value of the `SDKLiveTranscriptionOperationType` enum marks a complete sentence, while the other types, such as `Add` and `Update`, represent partial or streaming results. The guide lists partial results among its common pitfalls and recommends filtering by `GetMessageOperationType() == Complete`. Apply that check before writing a message to your transcript, and skip messages of other types.